**The Anthropic legal team's MCP connections**

MCP (Model Context Protocol), which lets information from other systems be pulled into Claude, was in use on Anthropic's legal team as of December 8, 2025. Anthropic's article of that date, "How Anthropic's legal team cut review times from days to hours with Claude," lists what the team connected Claude to: Google Drive, JIRA tickets, Slack messages and Google Calendar.